Storing, encrypting and rotating customers' API keys is work that a third-party platform can avoid when no key is passed to it in the first place. Customers can instead connect their Claude Platform organization to the platform, have usage billed straight to that organization, and keep their keys inside it. This arrangement is linked billing, available in beta on the Claude Platform.